**Turning on EFS for an existing workspace in the Claude Console**

*Where's the switch for Enterprise Frontier Safeguards in the Console? The workspace already exists.*

It's on the workspace's **Data retention** page in the Claude Console. Select **Enterprise Frontier Safeguards**, choose your bucket for both storage settings, and choose your key if you use one. Then save. The page might also ask about your end users.

These steps for Enterprise Frontier Safeguards (EFS) don't apply to the Default Workspace. A workspace on Legacy zero data retention can't have EFS turned on, and one linked to a single customer follows its own rules. If the workspace carries traffic, first get its customers' user profiles approved, send their IDs, and move other traffic out.